Four employees at Viktor's manufacturing plant wrote long, furious paragraphs about the parking lot. Dozens of others each left a short, mild line about unclear shift schedules. Last year's hand-made summary led with parking, and Viktor doesn't want that to happen again.

In Claude Cowork, the fix is to say how responses should be weighted. The recommended engagement survey prompt includes this instruction:

```
separate loud-minority comments from broad signal
```

A loud minority is a few people writing forcefully, while broad signal is something many different people raised. The phrase tells Claude to weight a theme by how many distinct respondents mentioned it, not by how strongly a few wrote about it. Viktor includes it when he asks Claude to theme the open-text responses and pick the top three themes for his one-page brief.